**Our headcount dashboard expects one line per employee, the way Claude Enterprise `user_usage_report` delivers it. Is grouping by actor enough on the newer endpoints?**

Not quite; you need a filter as well. An actor is the identity behind a request, and it isn't always a person. In the Usage and Cost Analytics API (beta), the equivalent of `user_usage_report` and `user_cost_report` is this pair of parameters:

```
group_by[]=actor&actor_types[]=user_actor
```

Send it to `/v1/organizations/analytics/usage` for tokens or `/v1/organizations/analytics/cost` for spend. If you group by `actor` and skip `actor_types[]`, the response also contains rows for non-user identities and one more kind of row, with `actor: null`, that holds usage not attributed to anyone. A dashboard that counts rows as people would overcount in that case.